Rolling back Anthropic's verifier for the beta Access Transparency log takes preparation before the upgrade. Make a copy of the saved state ahead of the new release's first run, and use the copy if you later return to the older release. Skipping this leaves only a file written by the newer release, and an older one reading it flags as failed all events that were still awaiting a checkpoint. The file in question is the one named by the `--state` flag of `axt-verify`.